**Audiences of the S&P Global tear-sheet skill**

The S&P Global tear-sheet skill, part of a partner-built plugin in the GitHub repository anthropics/financial-services, generates company tear sheets for four audience types. Equity Research serves buy-side and sell-side analysts evaluating an investment. IB / M&A serves bankers profiling a company in transaction context. Corp Dev serves internal strategic teams evaluating an acquisition target. Sales / BD serves commercial teams preparing for a client meeting.